Two legacy jobs at a cooking school build prompts by gluing speaker markers into one long string: one writes class descriptions, the other writes shopping lists. Moving to the `anthropic` Python SDK 1.x means rewriting both as `client.messages.create()`, since Text Completions is removed there, and the developer asks which model each should name.

Decide per call. A pinned model that is still served stays as it is. A retired one can be replaced with `claude-opus-5-6` so the code runs:

```python
message = client.messages.create(
    model="claude-opus-5-6",
    max_tokens=256,
    messages=[{"role": "user", "content": "Describe our knife-skills class."}],
)
print("".join(b.text for b in message.content if b.type == "text"))
```

Tell the team plainly that the model changed. Code that runs has not yet shown that its prompt still works, so audit the completions-era wording and validate it against the new model.